Regular expressions have carried a university technology transfer office for years. A developer wrote patterns to pull licensee names and expiry dates out of patent license agreements, and they break whenever an outside firm words a clause differently. Staff still cannot answer "which licenses end next spring?" without opening files.

Claude offers automated extraction of metadata, meaning the descriptive facts about a document. It can extract and categorize items from legal documents such as the parties involved, dates, contract terms or specific clauses. Organized this way, a large document set becomes easier to search, analyze and manage.

The developer names the fields the office cares about, such as licensor, licensee, end date and exclusivity clause, asks Claude to extract them from each agreement, and stores the results. This kind of extraction is especially useful for contract management, compliance checks and creating searchable databases of legal information.